# Code review: a Claude Code project settings file that opens too much

A pull request adds this to the project file `.claude/settings.json` for a team on macOS that uses an SSH agent socket and the iOS Simulator:

```json
{
  "sandbox": {
    "credentials": { "sigv4": { "presigned": "passthrough" } },
    "network": {
      "allowAllUnixSockets": true,
      "allowUnixSockets": ["~/.ssh-agent.sock", "/var/run/docker.sock"],
      "allowMachLookup": ["*"]
    }
  }
}
```

**`sigv4` is in the wrong file.** `sandbox.credentials.sigv4` has user or managed scope. It chooses how the sandbox proxy treats three AWS request forms it can't re-sign (`streaming`, `presigned`, `sigv4a`), and only when a request is signed with a masked credential pair's placeholder access key ID.

**Remove `allowAllUnixSockets`.** Setting it to `true` opens every Unix socket, the Docker socket included, which can give control of the host. At its default of `false`, macOS blocks Unix-socket connections except the paths in `allowUnixSockets`.

**Drop the Docker path.** Allowing `/var/run/docker.sock` lets a sandboxed command control the Docker daemon.

**Narrow `allowMachLookup`.** A lone `"*"` matches every XPC and Mach service. Commands can reach outside the sandbox to each allowed service, and the sandbox doesn't confine what that service does for them. A single trailing `*` matches just a prefix.

Suggested replacement:

```json
{
  "sandbox": {
    "network": {
      "allowUnixSockets": ["~/.ssh-agent.sock"],
      "allowMachLookup": ["com.apple.CoreSimulator.*"]
    }
  }
}
```

**Placement.** `allowUnixSockets`, `allowAllUnixSockets`, `allowLocalBinding`, and `allowMachLookup` are accepted in any settings file, with limits on project and local settings, and those limits apply to this file.